**`left_click_drag` in the Claude API beta computer toolset**

`left_click_drag` is a mouse action in the computer toolset of the Claude API's beta Messages reference. It clicks and drags the cursor from `start_coordinate` to `coordinate`. The input type is `BetaComputerLeftClickDragInput`, and a call to the action appears as a `BetaComputerLeftClickDragToolUseBlock`, the tool use block with these fixed values and input type:

```
BetaComputerLeftClickDragToolUseBlock
  type: "tool_use"
  input: BetaComputerLeftClickDragInput
  name: "left_click_drag"
  toolset_name: "computer"
```